Two routes lead to a self-hosted worker in Managed Agents (beta), and both end at one class. The first goes through the client: `client.beta.environments.work.worker(...)` is a factory that lives beside `environments.work.poller`, `stats` and `stop`. The second is a direct import from the language's helper package. In either case the class is `EnvironmentWorker`, found at these paths:

```
Python      anthropic.lib.environments
TypeScript  @anthropic-ai/sdk/helpers/beta/environments
Go          anthropic-sdk-go/v2/lib/environments
```